All 20 tests had to pass before the self-correction loops stopped rechecking component placement in a reconstructed building. Alongside those loops, independent verifier sub-agents graded every reconstruction, working in isolated context windows, and the historical record and its citations served as the standard for each build. Claude Opus 4.8 ran this whole verification process for Tekton, the 3D reconstruction platform that placed first at Anthropic's June 2026 Build Day hackathon.